An owner on a Claude Team or Enterprise plan may want members to be required to have a plugin, to get it installed by default, to have it available, or not to see it at all. Each of those four outcomes matches one of Cowork's plugin management options: require, install by default, make available, and hide. They apply in organizations whose members see Chat and Cowork as separate options.